Staff at a logistics firm keep pasting Outlook emails and SharePoint documents into chats by hand. Their administrator wants Claude to reach that content directly without hosting a server.

Claude Desktop on 3P (third-party) bundles a Microsoft 365 connector. It is turned on with an entry in the `managedMcpServers` managed-configuration key that sets `server` to `microsoft365` instead of a transport:

```json
{
  "name": "m365",
  "server": "microsoft365",
  "tenantId": "<Entra directory (tenant) ID>",
  "clientId": "<OAuth app client ID>"
}
```

Both IDs are required for this connector. `tenantId` is the organization's Microsoft Entra directory (tenant) ID, and `clientId` is the OAuth app client ID. The `name` is required as well and must be unique. An administrator working in the in-app configuration window finds this server listed as **Microsoft 365**.